`anthropic::credentials::AccessToken` is the type produced by the async function given to `ClientBuilder`'s `credentials()` method in the Anthropic Rust SDK (beta). `AccessToken::new(secret)` creates it, and `.expires_in(lifetime)` optionally attaches a lifetime. Here the token comes from the `oauth2` crate's `exchange_client_credentials()`, with `oauth` as the OAuth client and `http` as the HTTP client:

```rust
.credentials(async move || {
    let request = oauth.exchange_client_credentials();
    let token = request.request_async(&http).await?;
    let access_token = AccessToken::new(token.access_token().secret());
    anyhow::Ok(match token.expires_in() {
        Some(lifetime) => access_token.expires_in(lifetime),
        None => access_token,
    })
})
```